`govtribe-proposal-workflows` is the skill in the GovTribe plugin for Claude that works from government solicitations and amendments. It turns those documents into compliance checklists, requirement matrices, annotated outlines, proposal workbooks and draft responses. Its description in the Claude marketplace on claude.com says to use it for proposal compliance. It is one of five skills that the government contracting plugin includes.